**Another team calls Claude Opus 5.6 on Google managed Claude without ever enabling data sharing. My project gets a 403. How can both be true?**

Check whether your error message includes `requires data sharing`. On Claude Models on Google Cloud (Google managed), Claude Opus 5.6 returns that 403 until data sharing is turned on. Projects approved to use the model with zero data retention are exempt, which may explain the other team's result.

Turning on data sharing meets the model's retention requirement, and it has a consequence: Anthropic gains access to your prompts to Claude Opus 5.6 and its responses. If you need zero data retention, leave data sharing off and contact your Google Cloud or Anthropic account team.